**Toolset member calls: `toolset_name` plus `name`**

`toolset_name` appears on a Claude API `tool_use` block (Claude's request to run a tool) when the requested tool is a member of the computer use toolset or the browser use toolset. It holds `"computer"` for the first and `"browser"` for the second. On such a block, `name` gives the individual member tool being called, for example `screenshot` or `navigate`. Dispatch code should look at the two fields together when it picks a handler for one of these calls.